Chat messages, recording status and mute or video-off changes each have their own Zoom Meeting SDK event: `onReceiveChatMsg`, `onRecordingChange` and `onUserUpdate`. Arrivals, departures, the current speaker and meeting status use `onUserJoin`, `onUserLeave`, `onActiveSpeaker` and `onMeetingStatus`. The partner-built Zoom plugin in anthropics/knowledge-work-plugins handles all seven in its Pattern 3 example, attaching each handler with `ZoomMtg.inMeetingServiceListener()`.

```javascript
ZoomMtg.inMeetingServiceListener('onRecordingChange', (data) => {
  console.log('🔴 Recording status:', data);
  // Show recording indicator
});
```